**Q: If I use the interview-prep skill from Anthropic's human-resources plugin, what is Claude supposed to hand back?**

The skill, found in the anthropics/knowledge-work-plugins repository on GitHub, tells Claude to produce a complete interview kit with four parts. A panel assignment says who interviews for what. A question bank is organized by competency, meaning the key areas defined for the role, such as technical skills or leadership. A scoring rubric supports rating the candidates. A debrief template gives interviewers a structured format for sharing findings and making a decision.